Friday afternoon, a developer at a wholesale bakery is about to ship a one-line pull request. It appends Anthropic's "Payments, account numbers, and financial records" block to the system prompt of the Claude agent that drafts café statements and order emails. Since the wording comes from Anthropic, he figures it needs no trial run.

Anthropic advises testing the block on your own tasks, because it can change how Claude handles ordinary work. Its rules reach beyond sending money: they cover account numbers, claims that a check was done, figures in reports, and messages sent in a person's name. The bakery's statements and emails fall in that territory.

A sensible check is to run a set of typical jobs with and without the block and compare the results. The block should be copied word for word, and it guides Claude without enforcing anything.